**Recognizing a first cache write in Claude API usage numbers**

Zero tokens read from cache, a cache-creation count matching the full system message, and an input count covering just the user's question: this combination marks the first request that caches a system message through `cache_control` on its final block. A document embedded in the system message is part of the creation count. In the Messages API response, the three values appear as `cache_read_input_tokens`, `cache_creation_input_tokens` and `input_tokens` respectively.